**How to work a call transcript with the proposal-builder skill**

These steps follow the instructions that the proposal-builder skill, part of Anthropic's Small Business plugin, gives Claude for call and meeting transcripts, which it ranks as the richest form of job discovery.

**1. Confirm that the call can be read.** The skill lists Zoom's limits so that a missing transcript is not mistaken for an empty call. Zoom access is read-only and reaches only meetings that the owner hosted or attended. Each request for a recordings list covers a one-month range, so older history takes a second, earlier request. If a meeting is unreachable, Claude is to say which one and ask the owner for the recording or their notes. A proposal is never built on a call that Claude could not read.

**2. Read all of it.** The useful details tend to be in the middle, not in the summary.

**3. Pull out five things.**

- Direct quotes about what the customer wants. These go into the proposal, because customers recognize their own phrasing and it signals that they were heard.
- Constraints mentioned in passing. "We can only get in after 6" drives cost and never appears in a scope list.
- The person who actually decides. "I'll need to run it by the board" changes both the timeline and the follow-up.
- Budget signals. The skill calls a remark like "Last time we paid around 8" the most valuable sentence in the transcript.
- Complaints about the last vendor, which the proposal should quietly address.